Three Fable models and four Mythos models on Claude Platform can answer in JSON that follows a schema provided by the developer. Fable contributes `claude-fable-5-2`, `claude-fable-5-1` and `claude-fable-5`. Mythos has the same three versions, `claude-mythos-5-2`, `claude-mythos-5-1` and `claude-mythos-5`, and its fourth entry is `claude-mythos-preview`. All seven are supported models for the stable feature called structured outputs.